The capture guide of the `build-agent` skill, part of Anthropic's Small Business plugin, ranks an owner's corrections as the most valuable part of a task walked through in conversation. Corrections are the places where the owner said "no, actually". The guide explains that they encode rules the owner would never have thought to state, because to the owner those rules are obvious. Its illustrative example is "No, skip anything under USD 50", which it calls a business rule that would not have surfaced in any interview.